Among the Claude API's stop reasons, `model_context_window_exceeded` dates from September 29, 2025. Anthropic added it so that a developer could request the maximum possible number of tokens without calculating the size of the input. With this stop reason available, working out the input size was no longer a step that had to come before such a request.